Claude Security is an Anthropic product for finding and fixing vulnerabilities in software. It scans a codebase with the Claude Mythos 5.1 model, validates the findings that the scan produces, and suggests patches. A team then reviews those patches and decides whether to approve them. Claude Security is available in public beta for Claude Enterprise.